# Who Decides When a Claude Model Retires

A Claude model's retirement date depends on who operates the platform that serves it. Anthropic publishes a "not sooner than" date for each of its latest models, and that commitment covers the platforms that Anthropic operates. Partner-operated platforms choose their own dates.

The earliest commitment belongs to Claude Haiku 5.5, which retires no sooner than October 7, 2027. Claude Fable 5.2 follows with November 9, 2027. Claude Opus 5.6 and Claude Sonnet 5.6 share December 21, 2027.

Two offerings on cloud platforms track Anthropic's schedule. Microsoft Foundry follows the Claude API lifecycle schedule. Its deployments default to the Claude API model ID (the alias, where one exists), and a request sends the deployment name. Claude Platform on AWS follows Anthropic's first-party model lifecycle and uses Claude API model IDs, in the dateless form where the Claude API has an alias.

Two others keep separate calendars. Amazon Bedrock sets its own lifecycle dates. For Claude Sonnet 4.5 and later, it provides global endpoints with dynamic routing and regional endpoints with guaranteed data routing. Claude Models on Google Cloud (Google managed) also sets its own lifecycle dates, and it has global, multi-region and regional endpoints.

The distinction matters most on AWS, where both arrangements exist. A service that calls `claude-opus-5-6` through Claude Platform on AWS follows Anthropic's lifecycle. A service that calls `global.anthropic.claude-opus-5-6` through Amazon Bedrock uses the same model version under Bedrock's dates, so its owners cannot plan from the December 21, 2027 commitment alone.